**I want Claude to fix a script and then run it. Which tools should I give it?**

Give it the text editor tool together with the bash tool; the two pair well on the Claude API. The text editor tool lets Claude view and modify text files. The bash tool lets Claude request shell commands, which your application executes and answers with a `tool_result` block.

Each tool handles one half of the job. Claude makes the change to the file through the text editor tool, then asks through the bash tool for the command that runs it, for example `pytest` after editing a test.